**`owner` and `due_date`**

`owner` and `due_date` are nullable fields in the quality register record of Anthropic's claude-for-manufacturing plugin, written by `ncr-writeup` and `root-cause-capa`. `owner` is the person named as owner in the run and is never guessed; null reads *unassigned*. `due_date` is the next committed date: first the escape clock (the notification deadline), then an 8D due date stated by the customer. A null `due_date` reads *no due date* and is never shown as overdue.

```yaml
owner: "Priya Raman"
due_date: 2026-08-14
```